**Switching models in a hand-written Bedrock request**

Changing which Claude model answers a cURL request on Amazon Bedrock's `bedrock-runtime` endpoint means editing the URL. The inference profile ID, a routing prefix followed by the base model ID, fills the slot in `/model/{model-id}/invoke`, so Claude Opus 5.5 is reached at `/model/global.anthropic.claude-opus-5-5/invoke`. The JSON payload holds three things: the conversation in `messages`, the token limit in `max_tokens`, and the version string `bedrock-2023-05-31` in the field named `anthropic_version`.

```json
{"anthropic_version": "bedrock-2023-05-31", "max_tokens": 512, "messages": [{"role": "user", "content": "Write a haiku about rain."}]}
```